Nadia, a nurse finishing law school part time, has abandoned planners before because they locked in months of tasks she never agreed to. She wants a say before anything is saved.

The study-plan skill of the Law Student plugin in Anthropic's claude-for-legal repository builds that check in. Before writing `study-plan.yaml`, it tells Claude to summarize the plan in prose rather than raw YAML, under the header `STUDY NOTES — NOT LEGAL ADVICE`, and to ask: "Does this feel right? Too ambitious? Too light? Missing a subject?" Claude is to adjust to her answer and only then write the file. Just the first two weeks are scheduled day by day. Later time is allocated by week, and the daily schedule is filled in as she completes sessions, so the plan adapts to her actual progress.